**Once my Claude API tool loop stops getting `"tool_use"`, can I treat whatever came back as the final answer and show it to the user?**

Check the `stop_reason` first. The loop for client-executed tools, the ones your application runs, continues while `stop_reason == "tool_use"` and exits on any other value. Examples include `"end_turn"`, `"max_tokens"`, `"stop_sequence"` and `"refusal"`.

Leaving the loop means one of two things: Claude has produced a final answer, or it has stopped for another reason that your application should handle. Code that displays the response unconditionally would treat a `"max_tokens"` stop or a `"refusal"` as if it were a finished reply. Branch on the stop reason after the loop, and remember that those four values are examples rather than a complete list.